An admin for a code-review tool built on Claude Platform has added and verified an AWS KMS key. He selects his workspace on the Claude Console's Data retention page, but the field for choosing a key is missing. His organization has legacy zero data retention (Legacy ZDR).

Customer-managed encryption keys (CMEK), your own keys for protecting Claude data, need a workspace that retains data. In a Legacy ZDR organization, attaching one involves extra actions:

1. Select the workspace from the dropdown menu at the top of the page.
2. Select **Standard data retention**, which makes **Encryption key** appear.
3. Select the key and click **Save**.
4. Click **Accept** on the data retention terms.

The usual CMEK documentation checkbox and **Confirm** button are also part of attaching a key. The attachment is permanent, so he should be sure of both the workspace and the key.